A spreadsheet-analysis assistant connects Claude to accounting data through MCP servers and asks for answers in a fixed output format. Its architect is listing which parts of the setup a client would see in readable records once the client supplies its own storage for safety data.

The records are Enterprise Frontier Safeguards (EFS) Transcripts, readable copies of prompts and responses that reach the client's bucket only for requests that lead to a Safety Case. On Claude Platform, Transcripts leave out four things: the vendor's system prompt, tool definitions, MCP server definitions, and output schemas. They do show user messages, Claude's responses, and tool calls with their results.

The architect shouldn't mark the omitted items as fully protected. A customer who holds the bucket and sends requests might infer text that the vendor adds, including the system prompt and tool definitions, even with no Safety Case.